Before a recurring briefing is saved or scheduled, run it by hand in one Claude chat. Open with: "What are the most interesting things that have come out in the past week related to my line of work? Include news, new papers and preprints. Give me a link and a date for each one." Say which items were already known or off-topic, have Claude pull in things you wouldn't think to look up, and finish by asking for a single idea to change how you work. These are the first steps toward the weekly report in AI Fluency for Scientists (beta) on Claude Academy.